Kenji is designing the chat window for a research assistant built on the Anthropic API. His display code assumed that every reply was plain prose. Now that Claude runs Python for users, explanations, scripts and raw output all arrive in one response, and he wants to style them differently.

When Claude uses the code execution tool, the server-based tool that runs Python in an isolated Docker container, the response contains multiple types of blocks. Text blocks hold Claude's analysis and explanations. Server tool use blocks hold the actual code that Claude decided to run. Code execution tool result blocks hold the output from running that code.

Kenji can render each kind in its own way. Since Claude might execute code several times in a single response, his window should handle repeated code and result blocks.